Amara, a platform engineer at a logistics firm, wants an agent to call a command-line tool that her team uses daily. The tool logs in by reading a token from an environment variable, a named value that a program picks up from its surroundings. She needs somewhere to put that token so the agent can use the tool.

Claude Managed Agents has an answer in its vaults, which hold credentials for agents. Anthropic's June 9, 2026 release, the same one that introduced scheduled deployments in public beta, let vaults hold environment variable credentials.

The result is that agents can use CLIs, SDKs, and other services that authenticate through environment variables. Amara stores the token in a vault as an environment variable credential so that her agent can use the tool. An SDK that authenticates through an environment variable is covered in the same way.